Ben gave his whole repository write access in the sandbox runtime's settings, then wondered whether a Claude Code session could now plant a Git hook or rewrite the MCP configuration in that repository.

The sandbox runtime (`@anthropic-ai/sandbox-runtime`, a beta research preview) guards those spots with no setup from him. Whenever `denyWrite` and `allowWrite` overlap, `denyWrite` wins. At the project root, it refuses writes to `.git/hooks`, `.mcp.json`, `.claude/commands`, `.claude/agents`, and shell startup files.

It blocks `.git/config` as well, with one way out: setting `filesystem.allowGitConfig: true` lifts that particular denial. Ben would turn that on only if the session has to modify the repository's Git configuration. Coverage beyond the project root depends on the platform: macOS checks these denies at write time, while Linux and WSL2 build the list once at launch.